**Our setup doesn't quite look like the Claude apps gateway example in the claude-code repo, and I'd love more to compare against. I thought I heard AWS keeps its own samples somewhere. Is that true?**

It is. AWS maintains related Claude apps gateway samples that cover various customer environments. They live in the aws-samples/anthropic-on-aws GitHub repository, at https://github.com/aws-samples/anthropic-on-aws/tree/main/claude-apps-gateway. The README for the `examples/gateway/aws` directory in anthropics/claude-code lists that location as a related resource. The two sets are separate: the files in anthropics/claude-code are reference artifacts for running the gateway on AWS with Amazon Bedrock as the upstream, while the samples in aws-samples/anthropic-on-aws are the AWS-maintained ones.